**Can I cap how long Claude runs in a GitHub workflow when it goes through Bedrock?**

*We route Claude Code GitHub Actions through Amazon Bedrock. Is there a knob that keeps one run from going on too long and costing too much?*

Add `--max-turns` to the `claude_args` input of the `anthropics/claude-code-action` step. That flag bounds run length and cost. It isn't specific to Bedrock: it also works when the action uses Google Cloud's Agent Platform (`use_vertex: "true"`) or Microsoft Foundry (`use_foundry: "true"`). Starting from a Bedrock step like this one, put the flag inside the `claude_args` string next to `--model`:

```yaml
- uses: anthropics/claude-code-action@v1
  with:
    github_token: ${{ steps.app-token.outputs.token }}
    use_bedrock: "true"
    claude_args: '--model us.anthropic.claude-sonnet-4-6'
```